**Do I still need to tone down the self-congratulation?**

*With older Claude models, my coding agent's status messages felt like victory laps and read a bit robotic. Is that still what to expect from the latest ones?*

The default style has shifted. Compared with previous models, Claude's latest models are more direct and grounded, reporting progress in terms of facts and not self-celebratory updates. They are also more conversational: slightly more fluent and colloquial, and less machine-like. Individual models differ from these defaults, though. Claude Opus 5's user-facing responses can run long, Claude Fable 5.1 tends to write few progress updates during long tool-calling turns, and Claude Fable 5.2 sometimes does too. Read your model's prompting guide before deciding what to keep in the prompt.